An application running on Claude Sonnet 5 cannot use the Claude API's cache-preserving way to add or remove tools mid-conversation. Sonnet 5.5 and Sonnet 5.6 can, and so can Claude Haiku 5.5. Among the Opus models, 4.8, 5, 5.5 and 5.6 qualify; Claude Fable and Claude Mythos qualify in versions 5, 5.1 and 5.2. The mechanism these models accept is the pair of beta blocks `tool_addition` and `tool_removal`, turned on with `inline-tools-2026-09-15` or `mid-conversation-tool-changes-2026-07-01`.